Her Anthropic API key is saved, but Lena, a translator learning Python in the evenings, can't see how her notebook is supposed to pick it up and connect to Claude. The key sits in a `.env` file in the notebook's directory as `ANTHROPIC_API_KEY="your-api-key-here"`.

Two short steps connect the pieces. The `python-dotenv` package loads the file's environment variables, and the Anthropic Python SDK then creates a client, the object through which API requests are made:

```python
from dotenv import load_dotenv
load_dotenv()

from anthropic import Anthropic

client = Anthropic()
```

`load_dotenv()` comes first, and `Anthropic()` follows with no key written in the code. Lena can now call `client.messages.create()` to send prompts. The Claude Academy course "Building with the Claude API" uses this setup after installing both packages with `%pip install "anthropic<1" python-dotenv`.